A controller at a job shop opens the Claude for Manufacturing plugin's `.mcp.json` file, finds only one design tool declared there, and concludes that the plugin cannot reach the company's order system.

That file is not the full list. The plugin has four supported connectors: Microsoft 365, Oracle NetSuite, Infor M3 and Autodesk Fusion. Only Autodesk Fusion is declared in `.mcp.json`; the other three are enabled in Claude. NetSuite and M3 are the two options for ERP, the system that handles orders and invoicing, and a plant runs one of them.

If her shop runs NetSuite, it is supported even though it is absent from that file. The `onboarding` skill tests these four and gives setup steps only for them.